**Prompt caching: 5-minute, 1-hour and automatic**

Prompt caching comes with 5-minute and 1-hour durations, and both are generally available on the first-party Claude API, Claude Platform on AWS, Amazon Bedrock, Google Cloud Vertex AI and Microsoft Foundry. Automatic prompt caching is generally available on those five platforms too. One endpoint is different: Bedrock's `bedrock-runtime` answers a top-level `cache_control` with a 400 error, so requests sent there need explicit cache breakpoints.